**Q: We run Claude Code behind a Claude apps gateway with `CLAUDE_CODE_ATTRIBUTION_HEADER=0`. I assumed that blocks the `attributionProject` value entirely. Does it? And won't a group name be rejected since it isn't a UUID?**

Neither assumption holds in a gateway session. The Claude apps gateway receives the `attributionProject` value even when `CLAUDE_CODE_ATTRIBUTION_HEADER` is `0`. It then removes the value before forwarding the request.

Claude Code also skips the Project ID check in gateway sessions, so the value doesn't have to look like a claude.ai Project UUID or ID. On a gateway, the key can hold one of your identity provider (IdP) groups to log spend under that billing group. That use requires your administrator to set `admin.billing_group_tag`, plus v2.1.327 or later on the gateway and your machine.